**Q: I thought `CLAUDE.md` was just one file in my home directory. When I host the Claude Agent SDK, is that the only place memory lives?**

No, `CLAUDE.md` memory files come in two tiers with different default locations. The user-tier file is the one you're thinking of, at `~/.claude/CLAUDE.md`. If `CLAUDE_CONFIG_DIR` is set, it is instead the `CLAUDE.md` under that directory. The project-tier `CLAUDE.md` sits in the session's working directory, which is also where working-directory artifacts end up.

Both tiers are on the container's filesystem by default, so neither survives a restart, a scale-down, or relocation to a different node. They need storage you arrange yourself, such as a mounted volume or an object-store sync.